Sick-leave notices and notices under wage-notice statutes are examples of documents that some jurisdictions require an employer to give at offer or at hire. Finding out which notices are currently required, and whether a template exists, is therefore one of the research tasks assigned to Claude during an offer review. The statement and the task both come from Step 4 of hiring-review, a skill in the employment-legal plugin of Anthropic's claude-for-legal repository.